**Design note: dividing the work between Claude and code in a reminder assistant**

The reminder project in the Claude Academy course "Claude with Amazon Bedrock" splits one job between Claude and a Python notebook. Claude decides which steps a request needs, and tools, which are functions that Claude asks the notebook to run, carry those steps out.

**Planning stays with Claude.** Given several tools, the Claude model in the course's example divides a request into logical steps on its own and states its plan ahead of each tool call. One request can therefore drive a workflow of multiple calls. "Set a reminder to go to the doctor. The appointment is in 100 days" leads first to `get_current_datetime` for today's date, then to `add_duration_to_datetime` for the 100 days, and last to `set_reminder` for the reminder itself.

**Date arithmetic goes to code.** The middle call is a deliberate choice. The course notes that Claude isn't perfect at adding a duration to a date and time, so the project provides `add_duration_to_datetime` for that purpose. The function handles various time units, among them "seconds", "days" and "months".

**Execution is handled by two helpers.** The notebook defines `run_tool`, which takes a tool name and its input and calls the matching function. After it comes `run_tools`, which collects the `toolUse` parts. The singular and plural names are easy to confuse: routing by name happens in `run_tool`, and gathering `toolUse` parts happens in `run_tools`.